**Notebook**, the book icon at the top of a chat, shows the code that Claude has run with Claude Science. It becomes useful after Claude has run code, and it lays that code out step by step together with its results and figures. The view doesn't let you edit or run code, but you can download it as a Jupyter notebook.